**What happens in Inference hooks when Send file content is on but Anthropic can't read the uploaded file? Do I get a frame with empty content?**

You get no frame at all. When Anthropic has to send content and can't read the file, it skips the call to your AI security server, and your organization's **Failure handling** setting decides what happens to that file.

That is one of several cases where an upload never reaches you under file checks, the beta feature of Inference hooks for Claude Enterprise. Anthropic can refuse a file without a frame, for example one over your organization's size limit. It can also let a file proceed without a frame, for example one that no file check covers. Your server sees only some uploads.